A ski resort's snow-report agent runs on Claude Managed Agents, and its developer writes each event into a log table whose time column cannot be empty. Inserts fail now and then, always on messages that patrol staff sent while the agent was mid-task.

Each persisted event in a session has three fields: `id`, `type` and `processed_at`. The last is an ISO 8601 timestamp, set when the event finishes processing. An event you send can be queued behind earlier events, and `processed_at` is `null` for as long as it waits there. The column therefore has to allow empty values, with `null` read as "still queued."

Three sent types never show that gap: `user.define_outcome`, `user.custom_tool_result` and `user.tool_result`. The session processes them on receipt, so their timestamp is already present.